The compiler rejects `message.new_field` in a subtitle translation pipeline: the response struct has no such member, although the developer knows that the Claude API can return a value under that name.

In the Anthropic Rust SDK (in beta), a response field that has no type can still be read by turning the response into JSON. Add the `serde_json` crate:

```bash
cargo add serde_json
```

Then convert the message and index it by the field's name:

```rust
let message = client.messages().create(params).await?;
let fields = serde_json::to_value(&message)?;
println!("{}", fields["new_field"]);
```

`new_field` is a stand-in for the real name. If the response has no such field, the lookup gives null, so the pipeline should be ready for a null before it uses the value.